**Resolving `Marketplace "<name>" is registered from an untrusted source`**

This Claude Code error reports a marketplace (a plugin catalog) that uses a name reserved for official Anthropic marketplaces without coming from an `anthropics` GitHub repository. If you use the marketplace, remove it from your shell:

```shell
claude plugin marketplace remove <name>
```

Then add it again from the official `github.com/anthropics` repository. If you publish a third-party marketplace that had the name before it was reserved, give it a new name and ask your users to re-add it from your source.